# Design note: what each Claude Code control does not cover

Two Claude Code controls are narrower than their names suggest, and a policy design should record where each one stops.

**Denying WebFetch.** A permission rule governs a tool or command. Denying WebFetch takes away Claude's fetch tool, while an allowed Bash tool can still run `curl` or `wget` against any URL. Sandboxing is a different layer. Bash sandboxing can narrow the hosts such commands contact, though it isn't a security boundary.

**Only allowed accounts can be linked.** This setting, on the Git providers page for Team and Enterprise plans, starts off. Once on, it restricts which github.com organizations and personal accounts can be linked to the Claude organization. If only `example-corp` is allowed, neither a member nor an Owner can link a member's personal account. A link matters because Claude can act on a linked account's repositories as the Claude GitHub App, for features such as Code Review and Claude Tag.

The setting has two limits:

- It does not end existing links. An account that was already linked goes on working, allowed or not, until it is unlinked.
- It does not confine members' own cloud sessions. Members can still connect GitHub to Claude, and those sessions use each member's GitHub access, so the setting cannot be relied on to limit the repositories they reach.

**What Owners do control for cloud sessions.** The Cloud environments page on claude.ai is where Owners build organization-shared environments, which define network access level, environment variables, and setup script, and where they can turn off personal environments. The default environment is chosen elsewhere, at claude.ai/admin-settings/claude-code, and the Projects page holds the organization's on or off choice for Projects.